**What IDs can a category row have in the TypeScript Agent SDK's context usage response?**

Each row in `categories` of `SDKControlGetContextUsageResponse`, the return type of `getContextUsage()`, has an optional `id` on Agent SDK v0.3.304 or later. The type lists 13 values: `system_prompt`, `system_tools`, `mcp_tools`, `mcp_instructions`, `mcp_tools_deferred`, `system_tools_deferred`, `custom_agents`, `memory_files`, `skills`, `messages`, `autocompact_buffer`, `compact_buffer` and `free_space`.

```typescript
// q is the Query object that query() returned
const usage = await q.getContextUsage();
const memoryRow = usage.categories.find((row) => row.id === "memory_files");
```

A later Claude Code version can send a value that your installed types don't list. Treat any `id` you don't recognize as absent.